**A figure in the final report that no tool returned**

An agent looks up a price early in a task and quotes a price in its final report, but the two don't match. If the lookup result was cleared in between, the later figure may be made up, something that both Claude Sonnet 5.6 and Claude Sonnet 5.5 can do with cleared values. Verify that the results an agent depends on survive whenever old tool results are being cleared by `clear_tool_uses_20250919`, the context editing strategy.